Sales reps at a commercial cleaning company answer calls in one window and then hunt for the caller's account in another. Their CRM administrator wants the phone inside the CRM, with the caller's record appearing as the call comes in.

The partner-built Zoom plugin in Anthropic's knowledge-work-plugins repository outlines a Smart Embed CRM integration for this. It embeds the Zoom Contact Center softphone, a phone that runs in software, in a CRM with contact lookup and screen-pop, meaning the CRM brings up the matching record. The flow runs as follows:

1. Load the Smart Embed iframe.
2. Handle postMessage events: `zcc-init-config-request`, search, resize and engagement events.
3. Return contact search results and route the screen-pop in the CRM.

The CRM side answers the search with its contact results and routes the screen-pop. A fourth step is to keep feature flags aligned with the Smart Embed version path.